**Surviving a failed call and remembering where facts came from**

One failed request need not stop extraction over a whole corpus, and each extracted item can record the document that produced it. With the Anthropic Python SDK, wrapping each call in `except anthropic.APIError` skips the failed document, while an added `source_doc` key keeps the origin. The Claude Cookbook knowledge graph guide does both, with `extract()` as its structured extraction function:

```python
for doc in documents:
    try:
        result = extract(doc["text"])
    except anthropic.APIError as e:
        print(f"Skipping {doc['title']}: {e}")
        continue
    for ent in result.entities:
        raw_entities.append({**ent.model_dump(), "source_doc": doc["title"]})
```

Relations are stored the same way in `raw_relations`.